**`--plugin-dir` in the Claude Code CLI**

The `--plugin-dir` flag loads a plugin into Claude Code for the current session only. The path can point to a plugin directory, to a `.zip` archive, or to a folder of plugins, in which case several plugins are loaded. Each path needs its own copy of the flag:

```bash
claude --plugin-dir ./my-plugin
claude --plugin-dir A --plugin-dir B.zip
```

The second command loads from two paths, one of them an archive.